**When work items are queued**

Work items in a self-hosted environment on the Claude API are units of work, represented by the `BetaSelfHostedWork` object. They are queued in two situations: when a session is created, and when a long-dormant session receives a new message. The environment worker polls for that work through the beta Poll for Work endpoint (`GET /v1/environments/{environment_id}/work/poll`) and executes it in a self-hosted sandbox. The SDKs and CLI include a pre-built worker that handles this polling automatically.